**Why a loop keeps firing after `Esc` in Claude Code**

If a repeating prompt still fires after you press `Esc` or `Ctrl+C`, it may be a fixed-interval loop like `/loop 5m` or a task you set up by asking Claude directly. Neither key stops those. Tell Claude in plain language to cancel it, for example `cancel the deploy check loop`. Without a cancellation, the fixed-interval `/loop` ends on its own 30 days after it was started.